**I manage matter budgets at our firm and I'm new to this. Can the Litera connector tell me in Claude how much we've spent against a budget?**

It can, using the part of the connector called Foundation Scoping. Spend against budget is one of the things it lets you review, alongside a budget's summary, details, and categories. You can also use it to find budgets in the first place, and to look up clients, matters, and scoping codes. Foundation Scoping works in the Litera connector for Claude only if your firm has the matching Litera Foundation product. What you see is limited to the data you are authorized to view as the signed-in user.